**Interview question: what actually keeps one customer's workspace apart from another's?**

*Prompt for the candidate:* An application calls Claude for many customers and gives each customer a workspace, a division of an Anthropic organization that holds its own resources. Explain what enforces the separation on Claude Platform on AWS and on Claude Models on Google Cloud (Anthropic managed).

*A strong answer covers AWS first.* Each request carries an `anthropic-workspace-id` header that identifies its workspace. Identity and access management (IAM) policies refer to a workspace by its Amazon Resource Name (ARN) and grant or deny access to it. The team can therefore confine every IAM principal to a single customer's workspace. The candidate should volunteer the limit of this control: a Claude Console session spans the whole organization, and some Console pages bypass IAM checks.

*Then Google Cloud.* The workspace is named in the request's base URL, not in that header. IAM roles are granted on the Google Cloud project, so whoever holds a role holds it for all of the project's workspaces. With one workspace per customer, separation comes down to the application sending the correct workspace ID.

*Follow-up:* "What if a particular service on Google Cloud must be unable to reach some resources?" The expected reply is a second project. Workspaces inside one project keep resources apart without restricting who can read, use or manage them. A new project brings its own Anthropic organization, which means running the account setup again from step 2, enabling the services.

*Weak answer to watch for:* treating the two platforms as equivalent because both use IAM.